**What `/compact` does to CLAUDE.md and rules in Claude Code**

`/compact` triggers compaction in a Claude Code session, and instruction files come back afterward in two ways. The project-root CLAUDE.md survives: Claude re-reads it from disk and re-injects it into the session. Rules that have `paths:` frontmatter load again on demand rather than right away, and the same holds for a subdirectory's CLAUDE.md and its `.claude/rules/` files.